The numbers 20 and 256 mark how many strict tools a single request can carry: 20 on Claude Opus 5.5 and 256 on Claude Opus 5.6. An application with 120 tools that all use strict tool use therefore fits in one Claude Opus 5.6 request but goes over what Claude Opus 5.5 allows. This cap is one of the schema complexity limits, which Claude Opus 5.6 raises.